The contents of a vault credential request can get it rejected from a `limited` cloud sandbox in the Claude Managed Agents beta. In that case the Claude API returns 403, and the message begins `Requests sent from a sandbox with restricted network access are not allowed to set`. Allowing more hosts does not resolve it, so the request has to be sent from outside the sandbox. The field responsible is `auth`, or `Auth` for code written in C# or Go.